A TypeScript developer is building a command-line helper for freelancers' invoices. She cares only about Claude's finished answer and wants it in one call, however many function lookups happen along the way.

The beta tool runner in the Anthropic TypeScript SDK runs tools when Claude calls them and manages the conversation. Awaiting `client.beta.messages.toolRunner` runs the loop and yields the final message. She reads its text by looping over `finalMessage.content` and keeping blocks where `block.type === "text"`:

```typescript
import Anthropic from "@anthropic-ai/sdk";
import { betaZodTool } from "@anthropic-ai/sdk/helpers/beta/zod";
import { z } from "zod";

const client = new Anthropic();

const calculateSumTool = betaZodTool({
  name: "calculate_sum",
  description: "Add two numbers together",
  inputSchema: z.object({ a: z.number(), b: z.number() }),
  run: async (input) => String(input.a + input.b)
});

const finalMessage = await client.beta.messages.toolRunner({
  model: "claude-opus-5-6",
  max_tokens: 1024,
  tools: [calculateSumTool],
  messages: [{ role: "user", content: "What's 15 + 27?" }]
});

for (const block of finalMessage.content) {
  if (block.type === "text") {
    console.log(block.text);
  }
}
```

The `betaZodTool()` helper used here requires Zod 3.25.0 or higher.